Cost pushed a recipe assistant onto Claude Haiku 5.5, and now its developer wants any answer that gets cut off for policy reasons to finish on another model without the cook retyping the question.

Those cut-offs are streaming refusals: a safety classifier stops the Messages API stream, which ends with `stop_reason` `"refusal"`. Claude Platform has two ways to continue on a second model. Server-side fallback retries inside the API, and client-side fallback retries in the SDK. Both add the second model's events to the open stream.

Claude Haiku 5.5 narrows the choice. Server-side fallback isn't available for it. Client-side fallback works but retries only some refusals in a stream, and the client-side fallback reference lists which ones for each SDK. The app therefore still needs its own handler that replaces the partial text and removes the declined turn from history.